A developer looking for a request field that tells the Claude API how many recent turns to spare from summarization will not find one. The application makes that decision by dividing its history in two: an earlier part handed to the compaction request, and a later part held back to be sent word for word behind the summary. The dividing position is the cut point, and choosing it is the developer's job in keep-tail compaction, a beta pattern on Claude Platform.